**Deleting one Zoom recording file or a meeting's recordings**

To remove just one recording file, send `DELETE /meetings/{meetingId}/recordings/{recordingId}` (operation ID `recordingDeleteOne`). Without the recording ID, `DELETE /meetings/{meetingId}/recordings` (`recordingDelete`) deletes the meeting or webinar recordings. For reading, `GET /meetings/{meetingId}/recordings` (`recordingGet`) returns a meeting's recordings, and `GET /users/{userId}/recordings` (`recordingsList`) lists all recordings. The four calls are Cloud Recording endpoints of the Zoom Meetings API, documented in the Meetings reference of the partner-built Zoom plugin in Anthropic's anthropics/knowledge-work-plugins repository.